The Code Modernization plugin for Claude Code can be run step by step with these commands:

```
/code-modernization:modernize-preflight <name> --source <path to your code>
/code-modernization:modernize-status <name>
```

The first starts the work, and the user then follows the "next step" line that ends each command. The second can be run at any time and shows where the work stands and the exact next command. `<name>` is a short label made of letters, digits, `-` and `_`. The `--source` option makes a link at `legacy/<name>` and copies nothing.